Building your own environment for Claude's computer use tool takes four pieces. The first is a suitable virtualized or containerized environment, and the second is code implementing the tool's actions. The third is an agent loop, which talks to the Claude API and executes `tool_use` results with your implementations. The fourth is an API or UI that lets a user start that loop. For a complete starting point, the reference implementation is `computer-use-demo` in the `anthropics/claude-quickstarts` repository on GitHub.